**Reaching everyone in an organization with a Claude plugin**

A plugin author on a Claude Team or Enterprise plan who wants the entire organization to have access won't find an organization-wide choice in the share dialog. Direct sharing through **Share** is limited to members of the author's own organization and can't target all of them as one audience. Organization-wide reach comes from adding the plugin to the organization's library, where an Owner controls who can find and install it. The option that sends it there is **Publish to org**.